**Bash tool fields in PreToolUse input**

The `Bash` tool in Claude Code executes shell commands. When a `PreToolUse` hook fires for it, `tool_input` has these fields:

| Field | Type | Meaning |
| :- | :- | :- |
| `command` | string | The shell command to execute, such as `"npm test"` |
| `description` | string | Optional description of what the command does |
| `timeout` | number | Optional timeout in milliseconds, such as `120000` |
| `run_in_background` | boolean | Whether to run the command in background |

A `timeout` above the maximum is reduced to the maximum rather than rejected.